Screenshots and files from a Claude desktop session are captured and kept in the environment that the developer runs, and Anthropic does not store them. That is how a client-side tool works, and the computer use tool is one. Because the application controls where and how this data is stored, computer use is eligible for zero data retention, with restrictions for Covered Models. It is eligible for HIPAA readiness as well. Both statuses apply to the `/v1/messages` endpoint when the request includes the `computer` toolset or tool.